A 50/30/20 split determines how three valuation methods feed the weighted average price target of an equity research initiation report: 50% goes to DCF (discounted cash flow) analysis, 30% to trading comparables and 20% to precedent transactions. For every method the table lists an implied value range and a weighted value. This methodology summary begins the Valuation Analysis on pages 32-34 of the initiating-coverage skill's report template, published in the equity-research plugin of Anthropic's anthropics/financial-services GitHub repository.